Okta is one of the identity providers that work with Workload Identity Federation (WIF) on Claude Platform. WIF is the feature through which workloads authenticate to the Claude API using short-lived identity tokens from their own provider. The identities that this Okta integration federates are Okta service application identities. That identity type distinguishes the Okta route from the SPIFFE route, where a workload presents a JWT-SVID (a signed JSON Web Token carrying its SPIFFE ID).